**Session update rules, field by field**

The session update call in Claude Managed Agents treats fields in three ways:

- Overridable: `title`, `metadata`, and the session-local `agent.tools` and `agent.mcp_servers`.
- Restricted: `budget`, the session's spend cap, can only be changed or removed. Its amount is in cents, so "500" is $5.
- Create-only: `vault_ids`, the references to MCP credentials. An update request that sets this field is rejected.

Because of that last rule, vault IDs have to be supplied when the session is created.